Two workspaces at Henrik's game studio show different model names under what looks like the same limit, and some entries show no names at all. He suspects a bug.

Both results match how the Anthropic Terraform provider (public beta) documents the `anthropic_workspace_rate_limits` data source. The attribute `items.models` is a List of String giving the model names, including aliases, that an entry's limits apply to. It covers only the models that the workspace has access to, so it can differ between workspaces. It is `null` when `group.type` is not `"model_group"`, which explains the blank entries for groups such as files or batch. Henrik can filter to model families so that only those entries remain:

```hcl
data "anthropic_workspace_rate_limits" "studio" {
  workspace_id = var.workspace_id
  group_type   = "model_group"
}

output "models" {
  value = [for i in data.anthropic_workspace_rate_limits.studio.items : i.models]
}
```